Rating an account's health in Claude Cowork does not require a plugin, because an ordinary prompt does the job, including in organizations where an admin controls plugins and has not made one available yet. A head start exists for those who can add it: prebuilt customer success skills, /pipeline-review among them, that combine usage, tickets and sentiment into a single judgment. Those skills come in the Sales plugin, which covers account research, call prep, pipeline review and account health.